**Is there a gem for using Claude from Ruby?**

*I've got a small Ruby app and would love to have it say hello to Claude this afternoon. What's the shortest path?*

The Anthropic Ruby SDK is the `anthropic` gem on RubyGems. Add it with Bundler:

```bash
bundle add anthropic
```

Load it using `require "anthropic"`, build a client with `Anthropic::Client.new`, and send a Messages API request with `client.messages.create`:

```ruby
require "anthropic"

client = Anthropic::Client.new
message = client.messages.create(
  model: Anthropic::Model::CLAUDE_OPUS_5_6,
  max_tokens: 1024,
  messages: [{ role: "user", content: "Hello, Claude" }]
)
puts(message.content)
```

The constant `Anthropic::Model::CLAUDE_OPUS_5_6` selects Claude Opus 5.6. Ruby spells the token argument `max_tokens`, and `messages` is an array of hashes with `role` and `content` keys. Claude's answer is available as `message.content`.